**Q: How many ways does AWS have to reach the Claude Messages API? I counted two, and my teammate insists there are three.**

Your teammate has the right count. The Messages API has three AWS platform entries:

1. Amazon Bedrock
2. Amazon Bedrock (bedrock-runtime)
3. Claude Platform on AWS

The first two are easy to merge because their names overlap, but they are distinct entries, and Claude Platform on AWS stands as a third. For the Messages API, which is Anthropic's interface for prompting Claude models directly, the status is the same on all three: available for all models. Whichever of the three your team uses, the Messages API is supported there.